Three Opus models (Claude Opus 5.5, 5 and 4.8), three Sonnet models (Claude Sonnet 5.6, 5.5 and 5) and Claude Haiku 5.5 are all that Microsoft Foundry (hosted on Azure) lists for trading thoroughness against tokens. The Anthropic-hosted version of Microsoft Foundry lists 18 models for the same purpose. Neither hosting has a Managed Agents listing, which leaves the Messages API, where this setting is the effort parameter, `output_config.effort`.